An operations lead at a hotel group keeps an inventory of everything added to the team's Claude setup. The marketing staff want a connector for their social accounts, and she needs the exact names of the tools it brings.

The Claude marketplace listing for Windsor.ai for Social Media names 18 tools:

```
contact_windsor
create_custom_field
create_destination_task
execute_action
get_connector_authorization_url
get_connector_connect_info
get_connectors
get_current_user
get_custom_fields
get_data
get_destination_setup_info
get_destination_tasks
get_destinations
get_fields
get_options
get_subscription_url
get_windsor_login_url
list_actions
```

Thirteen of the names begin with `get_` and two begin with `create_`. The remaining three are `contact_windsor`, `execute_action` and `list_actions`. She records them under Windsor.ai for Social Media, noting that the connector analyzes and posts organic content on Instagram, Facebook, TikTok, YouTube, LinkedIn, Threads and Google Business Profile, and that it connects only social sources.